"No silent supplement" is a rule in the legal-clinic memo skill of Anthropic's claude-for-legal repository. It applies when a query to a configured research tool returns few or no results for a rule the memo needs. Claude is instructed to say so and stop, and not to fill the gap from web search or model knowledge without asking. Whether lower-confidence sources are acceptable is the supervising attorney's decision.